Gardeners using a plant-care app ask about this week's pest outbreaks and newly released seed varieties. To keep up, the developer pastes a few news items into the system prompt by hand every Monday, and the list is stale by Wednesday.

The web search tool in the Claude API fits this app. Anthropic launched it on May 7, 2025, allowing Claude to access up-to-date information from the web. With the tool available in the request, Claude can look up current information for a gardener's question, so the weekly paste can go.

A related tool serves a different need. The web fetch tool, launched in beta on September 10, 2025, let Claude retrieve full content from specified webpages and PDF documents. That one suits cases where the developer already knows which page Claude should read.